A senior credit analyst wants Claude to help write commentary on borrowers. Each company is different, and she judges them with rules of thumb that shift with the industry and the circumstances. She worries that a rigid checklist would produce worse commentary.

The skill-creator skill in Anthropic's financial-services repository describes three levels of freedom an author can give Claude in a skill, a reusable package of instructions and resources. The one suited to her work is high freedom, written as text-based instructions. The guide recommends it when multiple approaches are valid, when decisions depend on context, or when heuristics guide the approach. Her commentary meets all three conditions. So she writes her rules of thumb as ordinary prose in the skill's instructions, leaving out fixed scripts, and the specific route through each borrower's situation stays open.